# Decision guide: changing a Claude Tag Bundle credential

A Claude Tag Bundle holds credentials, and Anthropic's beta organization API changes one of them through Update Bundle Credential:

```
POST /v1/organizations/claude_tag/bundles/{bundle_id}/credentials/{credential_id}
```

Four questions settle how to make a change.

**Is the credential's `read_only` field true?** If so, the place to change it is claude.ai.

**Will the credential match requests that it did not match before?** If the update has that effect, the request must include the secret.

**Does the update change a setting in `auth`?** That case also requires the secret in the request. Either condition alone is enough to make the secret mandatory.

**Which fields need to be sent?** Any field left out of the request stays as it was. The update is all or nothing: when one field is refused, none of the fields are stored. The credential keeps its identifier through the change, so the same `{credential_id}` continues to refer to it.

The update form of the authentication description is `BetaClaudeTagBundleCredentialAuthUpdate`, which says how the credential authenticates. It has four options. Two carry the `Param` suffix, `BetaClaudeTagBundleCredentialBearerAuthParam` and `BetaClaudeTagBundleCredentialBasicAuthParam`. The other two carry the `Update` suffix, `BetaClaudeTagBundleCredentialGCPServiceAccountKeyAuthUpdate` and `BetaClaudeTagBundleCredentialOAuth2JWTBearerAuthUpdate`.